UI5 Modernization is a plugin listed in the plugin marketplace on claude.com. Its listing describes it as a complete toolkit for modernizing SAPUI5 and OpenUI5 applications, both referred to as UI5 apps. The toolkit consists of a structured five-phase workflow, started with `/modernize-ui5-app`, and 19 specialized fix skills that can be invoked individually for targeted fixes.